**Note to a new teammate: how our spreadsheet chat keeps its state**

Welcome. Our chat feature lets a user request a spreadsheet and then ask about it. It uses the Anthropic Python SDK, the Claude Messages API, the model `claude-opus-5-6` and Anthropic's pre-built `xlsx` Agent Skill. Skills run through the code execution tool, inside a container.

The opening request names the Skill and the tool but no container ID, so a container is created for it:

```python
client = anthropic.Anthropic()
skills = [{"type": "anthropic", "skill_id": "xlsx", "version": "latest"}]
tools = [{"type": "code_execution_20250825", "name": "code_execution"}]
first = {"role": "user", "content": "Create a sample sales dataset and analyze it"}

response1 = client.messages.create(
    model="claude-opus-5-6", max_tokens=4096,
    container={"skills": skills}, messages=[first], tools=tools,
)
```

The `container` object on `response1` reports the new container's `id` along with an `expires_at` timestamp. To hand the user the spreadsheet, we pull the file IDs out of the response and download them with the Files API.

When the user asks something further, the execution state follows the container ID, so the second request sends it:

```python
reply = "\n".join(
    block.text for block in response1.content if block.type == "text"
)

response2 = client.messages.create(
    model="claude-opus-5-6", max_tokens=4096,
    container={"id": response1.container.id, "skills": skills},
    messages=[
        first,
        {"role": "assistant", "content": reply},
        {"role": "user", "content": "What was the total revenue?"},
    ],
    tools=tools,
)
```

Adding the ID does not replace the other settings. The follow-up still repeats the `skills` list and still includes the code execution tool.